**`aws-secretsmanager:` material for the self-hosted Agent Proxy**

`aws-secretsmanager:<arn-or-name>` is the `material` value that makes Claude Code's self-hosted Agent Proxy read a secrets file entry from AWS Secrets Manager. Give the secret's ARN, or its name in the region that the `AWS_REGION` variable sets. Append `#<key>` to send one string field of a secret that contains a JSON object. The proxy needs outbound 443 to the region's Secrets Manager endpoint, or a VPC endpoint for it.

```yaml
example-api-token:
  material: aws-secretsmanager:<arn-or-name>#<key>
  allowed_hosts: [api.example.com]
```